**Auto-connect** is an authentication option for a custom connector in Claude, which is a remote MCP server added by its URL. It lets an organization's members connect without signing in themselves. The option exists only where the **Add custom connector** dialog offers it, so you may not see it. Its setup comes later than the other settings: you add the connector first and set up Auto-connect afterward.